**Q: What can the ip-legal `oss-review` skill actually review?**

The skill, part of Anthropic's claude-for-legal repository, handles three scopes, and each follows a different analysis path.

1. **A dependency list**, such as `package.json`, `requirements.txt`, `go.mod`, `Gemfile`, `Cargo.toml`, `pom.xml`, an SBOM (SPDX or CycloneDX) or a lockfile. Every entry is classified and the obligations are rolled up.
2. **A single library** that a team is considering adding. That package is classified, and its transitive dependencies are walked if they are available.
3. **Outbound code**, meaning the team's own code that it plans to open-source. The review checks what is embedded, both directly and transitively, whether the chosen outbound license is compatible with all embedded licenses, and whether the LICENSE / NOTICE files are correct.